# Capacity Memo: Fitting a 600,000-Word Archive into Claude Fable 5

**Request.** The editorial team wants to load a 600,000-word archive, plus scanned figures, into Claude Fable 5 and ask questions about it.

**Input type.** The figures are acceptable, because Claude Fable 5 reads text and images. Its answers are text only.

**Input size.** The first estimate assumed 750k words per 1M tokens, which put the archive at about 800k tokens. That ratio describes models that predate the current tokenizer, which arrived with Claude Opus 4.7. On the current tokenizer, 1M tokens holds roughly 555k words, or 2.5M Unicode characters. We are planning with that figure, which makes the archive about 1.08M tokens, more than Claude Fable 5's 1M-token context window. We will split it into two halves of about 540k tokens each.

**Caching.** Prompt caching stores a half once so that later questions read it at a lower rate. At Claude Fable 5's listed prices, each half costs:

- $6.75 for a 5-minute cache write ($12.50 per million tokens)
- $10.80 for a 1-hour cache write ($20 per million tokens)
- $0.54 per cache read ($1 per million tokens, a tenth of its base input price)

**Output size.** Responses on the synchronous Messages API stop at 128K tokens. An editor asked about 300k-token outputs. Those come from the `output-300k-2026-03-24` beta header on the Message Batches API, which covers Claude Opus 5.5, Opus 5, Opus 4.8, Opus 4.7, Opus 4.6, Sonnet 5.5, Sonnet 5, Sonnet 4.6 and Haiku 5.5. Claude Fable 5 is not listed, so longer deliverables will be produced in parts.